A sign-in connection is the kind of connection in Claude Platform OAuth (beta) that ties a person's Claude account to your app. Connections in general are records of a link to your app. The sign-in kind should not be confused with a customer's connection, where the two ends are a customer's Claude organization and a user profile, the record in your own Claude organization that stands for that customer.